After installing `@anthropic-ai/sdk` for a logistics company's internal tool, Dana stares at an empty file. She knows that she needs an object for talking to the Claude API, but she is unsure what to import or how to construct it.

In the Anthropic SDK for TypeScript, the client class is the default export of the package. Dana imports it without curly braces, under the name `Anthropic`, and creates an instance with `new`, passing an options object:

```js
import Anthropic from '@anthropic-ai/sdk';

const client = new Anthropic({
  apiKey: process.env['ANTHROPIC_API_KEY'],
});
```

The `apiKey` option carries her API key. Reading it from the `ANTHROPIC_API_KEY` environment variable is also the default, so she could leave that option out when the variable is set. The resulting `client` is what her server-side code then uses to send requests, for example through `client.messages.create`.